**AirOps: the direction of its agents**

AirOps, whose platform shows marketing teams how their brand appears in AI search, was working to extend what its Claude-based agents do, according to Anthropic's case study on the company. The intended shift was from surfacing gaps in AI search visibility to acting on those gaps autonomously. The case study presented this as a future AirOps was building toward, and it attached a condition: the right human checkpoints would be built in.